A purchasing coordinator is comparing software for her publishing company, and the Anthropic API is on the shortlist. She already knows the headline: by default, Anthropic does not use inputs or outputs from its commercial products to train its models, unless a user explicitly reports feedback or bugs or otherwise allows the use of their data. She has further questions, and she would like to reach Anthropic about one that concerns privacy.

Two Anthropic resources fit: the Trust Center and the Commercial Terms. They give more information about using an Anthropic commercial offering, such as Claude for Work, the Anthropic API or Claude Gov. They are also where Anthropic directs people who want to know how to contact it on a privacy-related topic. She can read both for her comparison and look there for the way to raise her privacy question.